**Q: We have a cron box whose only job is to start a Claude Managed Agents session every Monday. Can the platform take that over?**

Yes. Managed Agents (beta) has scheduled deployments, which run an agent on a recurring cron schedule. You create one with the CreateDeployment operation:

```
POST /v1/deployments
x-api-key: <key>
anthropic-version: 2026-10-21
anthropic-beta: managed-agents-2026-04-01
```

The new deployment gets an ID that begins with `depl_`. From then on, every firing of the schedule creates a session, which is the work your cron box does today. In the Python and TypeScript SDKs the method is `client.beta.deployments.create`, and the SDK sets the `anthropic-beta` header for you.